Four platforms offer live previews of Claude Managed Agents response text, known as event deltas: Claude Models on Google Cloud (Anthropic managed), Claude Platform on AWS, Amazon Bedrock, and the Claude API. All four list the feature as beta. The beta header value that goes with it is:

```text
managed-agents-2026-04-01
```